# Questions and answers for engineers operating a Claude API integration

**How can my code learn a model's token limits?**
Ask the Models API. As of March 18, 2026, `GET /v1/models` and `GET /v1/models/{model_id}` include three capability fields: `max_input_tokens`, `max_tokens` and an object named `capabilities`. Querying them tells a program what each model supports.

**Do very long prompts draw on a separate rate limit?**
No. The 1M token context window once had dedicated rate limits, and they were removed for all supported models on March 13, 2026. Standard account limits now apply whatever the context length.

**My interface hides extended thinking. Can I stop receiving the text?**
Yes. The `display` field for extended thinking, launched on March 16, 2026, exists for that case. Setting `thinking.display: "omitted"` leaves thinking content out of the response, which makes streaming faster. The response still contains thinking blocks, but their `thinking` field is empty.

**Does omitting thinking break multi-turn conversations or lower the bill?**
It does neither. Each thinking block keeps its `signature`, which preserves continuity across turns. Billing is the same as when the content is shown, so the reason to use `"omitted"` is streaming speed.

**Is there a command-line client for the Claude API?**
The `ant` CLI has filled that role since April 8, 2026. It allows faster interaction with the API and has native integration with Claude Code.

**How can I keep API resources versioned?**
The `ant` CLI supports versioning API resources in YAML files, so a team that wants its resource definitions stored as files can use it for that purpose.